**What are desktop extensions in Claude, and what can they reach?**

Desktop extensions are locally installed add-ons that the Claude desktop app supports. They give Claude access to three kinds of things on your computer: local file systems, browsers, and native applications. Their purpose is to connect Claude with your local tools and files. They differ from web-based connectors such as Google Drive and Slack, which work on web, desktop, and mobile alike. In an enterprise deployment of the Claude desktop app, an organization can pre-approve which desktop extensions its team can access.